Step 1 of the Meeting SDK Unreal 5-Minute Preflight Runbook, in the Zoom plugin of Anthropic's knowledge-work-plugins repository, is called "Confirm Integration Surface". It asks the developer to confirm that the work is a Meeting SDK embed path for Unreal, not a REST `join_url` only. It advises choosing the default/full UI first and moving to a custom UI after join/start is stable. It also notes that wrapper platforms, namely Web, React Native and Electron, require extra runtime and bridge checks.